Before deploying a Claude Agent SDK application, after changing an existing one, or right after creating a new project, a developer may want the code checked. A plain request such as "Check if my SDK app follows best practices", "Verify my TypeScript Agent SDK application" or "Verify my Python Agent SDK application" starts that check, and it also happens without a request after `/new-sdk-app` builds a project. The agents doing the work are the Agent SDK Development Plugin's `agent-sdk-verifier-ts` and `agent-sdk-verifier-py`.